One removed chat leaves a trace in a Claude Enterprise organization's Compliance API results while another cannot be fetched at all, and the cause of removal explains the gap. The trace, consisting of a blank `name`, a filled-in `deleted_at` and content-free messages, marks a chat that its user deleted in claude.ai. Otherwise, stored chats, files and projects remain for whatever period the retention policy permits. A chat past that retention window, or one deleted by a Compliance API call, is hard-deleted and no longer retrievable.